`sendMessage` is the send function of the React `Chat` example in the Zoom plugin (anthropics/knowledge-work-plugins), written for the Zoom Video SDK for Web. It returns early when the trimmed input is empty or the privilege is `ChatPrivilege.NoOne`. A selected receiver gets the text through `chatClient.send`; with none selected, `chatClient.sendToAll` is used. The input is cleared after a successful send.

```typescript
const sendMessage = async () => {
  if (!inputValue.trim()) return;
  if (privilege === ChatPrivilege.NoOne) return;

  try {
    if (selectedReceiver) {
      await chatClient.send(inputValue, selectedReceiver);
    } else {
      await chatClient.sendToAll(inputValue);
    }
    setInputValue('');
  } catch (error) {
    console.error('Send failed:', error);
  }
};
```